**"Every time X, always do Y" belongs in a hook**

Anthropic's "Steering Claude Code" article, dated June 18, 2026, addressed instructions of the form "Every time X, always do Y" written into CLAUDE.md, Claude Code's always-loaded project file. When the behavior should happen reliably, such as running prettier after every edit or posting to Slack on completion, the article advised using a hook in `settings.json` instead. Its reasoning: "The model choosing to run a formatter is different from the formatter running automatically."